A path like `/memories/../../secrets.env` can reach files outside the memory directory unless something blocks it, and that something has to be your code. Each file operation that Claude requests is executed by the developer's application, which makes protecting memory storage the developer's responsibility. Path validation on every command is required, and size limits and expiration of old files belong to the same set of duties. This division follows from the client-side design of the memory tool in the Claude API, where you control where and how the data is stored.